**Q: What's the general shape of the command for registering an MCP server that runs on my own computer in Claude Code? I want to add Airtable and it needs an API key.**

A server that runs locally is called a stdio server. The pattern is options, then a name, then a double dash, then the launch command:

```bash
claude mcp add [options] <name> -- <command> [args...]
```

For Airtable, that becomes:

```bash
claude mcp add --env AIRTABLE_API_KEY=YOUR_KEY --transport stdio airtable \
  -- npx -y airtable-mcp-server
```

Here `--env` puts the key in the server's environment, `airtable` is the server name, and `npx -y airtable-mcp-server` starts the process. Keep `--transport stdio` between `--env` and the name, because a name directly after `--env` gets rejected.